**Q: Writing a runbook for the people who review confirmations in our Managed Agents sessions. What can shift between the request and their click?**

With async tools in Claude Managed Agents (beta), the agent calls tools from scripts and the session keeps going while one call awaits confirmation. Three things belong in the runbook.

1. **Order can change.** A call that a reviewer allows can start while an earlier call is still waiting.
2. **Files and the shell can change.** Other calls can alter files, the shell's working directory, and its environment variables in the meantime. A confirmation covers the call's input, not the file or shell state that the call reads.
3. **The goal can be reached anyway.** Before the reviewer answers, the agent can accomplish what the waiting call was for in another way.